Does a TypeScript project need a file of its own interfaces for messages, responses and tools before it can talk to the Claude API? It does not, and writing one should be avoided, since such definitions repeat what the SDK already provides. Whenever a variable or function parameter holds Claude API data, annotate it with the matching type from `@anthropic-ai/sdk`, for example `Anthropic.MessageParam`, `Anthropic.Message` or `Anthropic.Tool`.